Typed flags and response transforms for Claude API calls made from a terminal come from Anthropic's official command-line tool. A developer who wants to try a request by hand, or to put one in a shell script, can use it for either purpose. That tool is `ant`, whose newest release is `2.24.0` and whose home is the GitHub repository `github.com/anthropics/anthropic-cli`.